**Edits to existing agents deploy fine after merge, but `memory_stores/` got a new file yesterday and no memory store appeared in our Claude workspace. Where should I look?**

Check whether the CI command has a path argument. A bare `ant apply --yes` reconciles only the files that the lockfile, `claude-lock.json`, already tracks. That explains the pattern: existing agents are tracked and get updated, while a newly added file is skipped. You may not have noticed locally, because at a terminal `ant apply` lists untracked resource files under the lockfile's directory and offers to add them.

Name the project directory in the job that runs on your default branch after merge:

```bash
ant apply --yes .
```

Commit the updated lockfile at the end of that job so the new resource stays tracked.